`auto` hands the decision on each tool call to the server in Claude Managed Agents (beta), and it should not be mistaken for human oversight. A call that the server allows runs without any person reviewing it, and its effects might not be reversible. For a tool whose calls a person must see before they run, set `always_ask` on that tool, since that policy holds every call for approval.